The finance director of an online marketplace, Wei Ling, has one question before a shopping assistant goes live: can it charge a customer or submit a purchase by itself?

In anthropics/commerce-agents, the shopping agent reaches a store only through the `StorefrontBackend` class in `shopping_agent/backend.py`, and no method of that class places an order or moves money. Payment is handed elsewhere. The method `checkout_handoff`, which has a default implementation, names where payment happens: a hosted checkout URL, or one URL per seller. The host then renders it. For Wei Ling's marketplace, where a cart may hold goods from several sellers, the per-seller form is available. The agent can work with the cart through the backend's four cart methods, but the order and the payment take place at the checkout that `checkout_handoff` names.